For two years a backend developer at a logistics firm has postponed moving a critical service off an old language version, and she wants a documented example of such a jump on a system that matters. Anthropic's Satispay case study has one. Satispay, the Italian payment network, used Claude to upgrade its core transaction service, the system that runs every payment on its network. The team took the service from Java 8 to Java 21 and through a major upgrade of the Spring framework. The original estimate was four weeks, and the work was finished in under four days. Anthropic's case study describes this as 10x faster modernization, says the upgrade was completed safely, and calls it the clearest single proof point of Satispay's results with Claude.